**Q: I'm drafting the internal announcement for our Claude Enterprise key rollout. What should it say about coverage and impact?**

Include two points. On coverage, a customer-managed encryption key (CMEK) on Claude Enterprise protects data written from the time the key is added onward, so don't describe it as covering earlier data. That period starts once your AWS KMS key has been added, which claude.ai confirms with **Encryption key configured.**

On impact, adding the key turns off or changes some features for every user, because CMEK applies to the whole organization. Tell your users which features changed, and learn that list yourself before you click **Add**. The announcement can also say the change is permanent, since the key can't be removed from the organization or replaced.